**Postmortem: a nightly reconciliation job that never balanced**

*Background.* An illustrative team used Claude Platform with customer-managed encryption keys (CMEK) and Access Transparency, the feature that reports human views of covered content by Anthropic personnel as `anthropic_access` events in the Compliance API Activity Feed. A nightly job compared the last day's events with decryption entries in CloudTrail and raised an alert on any mismatch.

*Cause 1: the counts were never meant to match.* A cloud KMS audit log (CloudTrail, Cloud Audit Logs, or Azure Monitor) records Anthropic's use of the key. Keys are cached for short periods during operation, so one human read does not necessarily leave its own decryption entry.

*Cause 2: the window was too short.* Events are delivered within 2 business days of the access. A one-day lookback assumed faster arrival and lost late events.

*Cause 3: one event type was filtered out.* When Anthropic preserves content outside the customer's key for safety reasons, it emits a separate `cmek_preserve` event on the same feed. The job requested only `anthropic_access`.

*Cause 4: events lacked context.* The application discarded the `id` of each Messages API response, so nobody could say which request had been viewed.

*Fixes.*
1. The feed became the per-access record, and CloudTrail became an independent confirmation of key usage patterns.
2. Alerts and exports now look back 2 business days, and consecutive `created_at` polling windows overlap by at least that much.
3. Both event types are collected.
4. Each response `id` is saved beside the application, end user, and conversation behind the request, ready to be joined with an event's `resource_details.id`.